**Briefing: the Appwrite plugin for Claude Code**

Appwrite is the name of a plugin listed in the Claude plugin marketplace on claude.com, at `https://claude.com/marketplace/plugins/appwrite`. The plugin is a bundle of Appwrite tools, and the product that it is meant for is Claude Code.

According to the listing, the tools include three kinds of component:

1. **SDK skills.** SDK is short for software development kit.
2. **Appwrite MCP servers.** MCP stands for Model Context Protocol. The listing names one of these servers specifically, the hosted Appwrite MCP server.
3. **Deployment commands.** These are the plugin's commands for deployment work.

The listing describes the plugin twice, in nearly the same words. Its summary line reads: "Appwrite tools for Claude Code, including SDK skills, the hosted Appwrite MCP server, and deployment commands." Its description reads: "Appwrite tools for Claude Code, including SDK skills, Appwrite MCP servers, and deployment commands." The two sentences agree on the SDK skills and the deployment commands. They differ only in the middle item, where the summary speaks of a single hosted server and the description speaks of MCP servers in the plural.

Alongside these descriptions, the marketplace entry offers a link to view the plugin's source, and it showed a count of 725 installs.